**No SDK here, just raw HTTP. Which URL streams the events of a single agent in a Claude Managed Agents session?**

Use `/v1/sessions/{session_id}/threads/{thread_id}/stream`. Each agent in a multiagent session works in a session thread, and every thread has a stream at that path. It's a different endpoint from `/v1/sessions/{session_id}/events/stream`, the session-level stream, which counts as the primary thread and shows a condensed view of activity across all threads. Managed Agents is in beta, under the beta header `managed-agents-2026-04-01`.

Keep in mind that a thread's stream never replays what happened before you connected. If you attach halfway through the agent's work, the earlier events won't come down that connection. To get the complete history, list the thread's events.